**`org_parent_search_performed`: where's the search query?**

There isn't a field for it. In the Claude Compliance API, the `org_parent_search_performed` activity records that an organization parent search was performed, and it has no fields specific to the search. The full set you get from `GET /v1/compliance/activities` is `type`, `actor`, `id`, `created_at`, `organization_id` and `organization_uuid`. From these you can tell who acted (`actor`) and, when `created_at` is present, at what time. Neither a query string nor search results are part of the activity, so a report built on this event is limited to those common fields.